Reading a board's status from Claude Cowork needs read access to monday.com, while adding a task or building a form needs write access. Both are available in full through one plugin, whose marketplace listing describes it as "secured with OAuth", the authorization method it uses. That plugin is the official monday.com plugin for Claude Cowork.